Rashid looks after developer tooling for a small company where several people have written Claude Code mods. He wants to see which files those mods read, and he had planned to ask every author to add logging by hand.

One more mod can do the watching. In Claude Code, a mod acts through the mods API, the `$` object that its hooks receive, and events decide when hooks run. File, process, network, and most other mods API calls are themselves events. A call to `$.fs.read`, for example, is also the `fs.read` event. A mod earlier in the chain can observe, rewrite, or refuse those calls.

Rashid writes a mod that hooks `fs.read`, and it has to sit earlier in the chain than the mods it watches. The other authors should expect that their calls may be changed or refused. The rule covers most calls, not all.